**I'm a clinical reviewer and new to this. When Claude hands me a prior auth recommendation, what will I see, and can I say no?**

You can decline it or change it. In Step 2 of the Decision & Notification subskill, part of the Prior Authorization Review Skill in Anthropic's anthropics/healthcare repository, Claude is instructed to show you an assessment summary. That summary lists the recommendation (APPROVE/DENY/PEND), a confidence percentage, the policy ID and title, the count of criteria met, the count of documentation gaps and the rationale. Claude then asks: "Accept this recommendation as the final decision? (Yes/No/Override)". Answering Yes proceeds with the recommendation as it stands. Answering No exits and returns you to the menu. Choosing Override lets you change the recommendation to a different decision.